Deal-sourcing, a private equity skill in Anthropic's anthropics/financial-services repository, lists five trigger phrases in its description: "find companies", "source deals", "draft founder email", "check if we've seen this company", and "outreach to founder". The phrases correspond to the workflow that the skill covers, which is discovering target companies, checking for existing relationships, and drafting emails to founders.